**Q: I'm going to host an MCP server without any login. Is there guidance from Anthropic on keeping it from getting hammered?**

Yes. Anthropic's `mcp-server-dev` plugin, in the GitHub repository anthropics/claude-plugins-official, contains a skill called `build-mcp-app`, which adds interactive UI widgets to MCP servers. One of that skill's reference files, `abuse-protection.md`, is titled "Abuse protection for authless hosted servers". "Authless" means the server accepts requests without a token. The file covers why such a server has no per-user identity, Anthropic's egress IP ranges, a tiered token-bucket rate limiter, the `trust proxy` setting, whether to allowlist Anthropic's IPs, and caching upstream responses. Its path is `plugins/mcp-server-dev/skills/build-mcp-app/references/abuse-protection.md`.